A secondhand bookshop's inventory tool needs its agent to read 140 uploaded supplier lists. After the first launch failed, the developer split them across three opening messages of fewer than 50 files each, and the request still came back with status 400. In Claude Managed Agents (beta), those opening messages sit in `initial_events` on the session create request, and the cap of 100 file-sourced `document` content blocks is counted over the whole list. It is not a per-event limit, so 140 files exceed it however they are divided, and the create request has to carry 100 or fewer in total.

A separate limit covers size: a request body over 32 MB is rejected with status 413. The status code tells the two problems apart, although 400 also covers other rejections, such as a `user.define_outcome` event without a `rubric`.